Creating an account brings no complimentary credits, and there is no no-cost usage level or sign-up trial to fall back on. This is how the Claude API works for new accounts. A student planning a weekend prototype, for example, should expect either to purchase credits at `platform.claude.com/spending/billing` or to use the API credits that come monthly with a Max, Ultra, or Team plan. A trial is something that enterprise evaluators discuss with Anthropic's sales team.